Before copying every file out of its staff's claude.ai chats, a biotech lab wants to estimate the disk space and sort files by type and date. The first draft fails with a missing `created_at` on files that Claude produced.

The needed details come with the messages themselves. In the documented example response of the Compliance API's Get chat messages endpoint, the two file arrays carry these fields:

| Array | Fields |
|---|---|
| `files` (typically user attachments) | `id`, `filename`, `mime_type`, `size_bytes`, `md5`, `created_at` |
| `generated_files` (made through tool use) | `id`, `filename`, `mime_type`, `size_bytes`, `md5` |

Summing `size_bytes` gives the estimate, and `mime_type` gives the type, such as `application/pdf` or `text/csv`. Only the `files` entry in that example has `created_at`, so the script should treat that field as optional.

The lab needs a Claude Enterprise organization and a Compliance Access Key with the `read:compliance_user_data` scope.